**Troubleshooting: requests fail on another install after MCP tunnel cleanup**

**Symptom.** An administrator corrected the tunnel ID of one Claude Enterprise MCP tunnel install, then had an Owner revoke its certificate authority (CA) on the tunnel whose ID it had used by mistake. Requests to a different install on that tunnel began failing right away.

**Likely cause.** The second install uses the same CA. Revoking a CA breaks requests immediately for every install that still relies on it.

**Recovery.** Failures last until one of two things happens: an Owner (Owner or Primary Owner) adds the CA again, or the CA is replaced. The Owner reaches the tunnel's page through **Organization settings > Tunnels** in claude.ai.

**Prevention.** Cleanup after a wrong domain or ID includes a comparison that comes before any revocation on the wrong tunnel:

1. Print the corrected install's CA fingerprint.
2. Print the fingerprint of each install of the wrong tunnel, running or stopped, addressing each by its own install name.
3. If any other install there shows a matching fingerprint, leave the CA in place on the wrong tunnel.

After the comparison, the Owner goes to the wrong tunnel's page and revokes the tokens that the corrected install and its added hosts used on it. The CA bearing the corrected install's fingerprint is revoked there too, unless the comparison showed that it must stay.

Two limits apply throughout. The wrong tunnel is the only place where this cleanup revokes a CA, and any token or CA still used by one of that tunnel's installs is kept. On research preview tunnels, the procedure requires release 3.0.0 or later.